Claude for Legal, published in the GitHub repository anthropics/claude-for-legal, is a collection of reference agents, skills and data connectors for legal work. It targets the workflows its authors say they see most: in-house commercial, privacy, product, corporate, employment, litigation, regulatory, AI governance and IP. It also covers what it calls the learning side of the practice, meaning law school clinics and students.